**Quote handling when parsing frontmatter in bash**

Quote handling is one of the best practices that the plugin-dev plugin-settings reference draws from the multi-agent-swarm and ralph-loop plugins. When a bash hook pulls a value out of the YAML frontmatter of a `.claude/plugin-name.local.md` file, it should strip surrounding double quotes. The step is needed because YAML permits both `field: value` and `field: "value"`. The command for it is:

```bash
sed 's/^"\(.*\)"$/\1/'
```